A freight marketplace's agent on `claude-sonnet-5-6` has `verify_carrier`, which takes minutes, and `pay_deposit`, which moves money. The system prompt says to pay only after verification passes, and the developer assumes that sentence is enough.

It isn't once `verify_carrier` uses async tools on the Messages API. The application answers that call with a `tool_result` whose `status` is `"running"`, and Claude keeps working while the call runs. It can call a risky tool, such as a payment or a deploy, before an approval or check has passed. Agents with such tools are the ones for which safe handling of tool output matters most.

The rule belongs in the application's own code. The handler for `pay_deposit` consults the application's record of the verification and declines to pay unless it passed, without relying on Claude to enforce the order:

```json
{ "type": "tool_result", "tool_use_id": "toolu_02", "content": "Not paid: carrier verification has not passed yet." }
```